`anthropic.BetaContextManagementConfigEditUnionParam` is the element type of the `Edits` slice under `ContextManagement` in the Anthropic Go SDK. As a union, it stands for one of several edit kinds, and the kind is picked by setting an `Of...` field to a pointer. `OfCompact20260112` selects compaction, and `OfClearToolUses20250919` selects clearing old tool results. Both are beta Claude API features with separate betas: `compact-2026-01-12` and `context-management-2025-06-27` respectively.

```go
Edits: []anthropic.BetaContextManagementConfigEditUnionParam{
    {OfCompact20260112: &anthropic.BetaCompact20260112EditParam{}},
},
```